"Always allow" and "Blocked" are two of the three connector permission levels on a Claude Enterprise custom role. "Always allow" makes every tool on the connector available, and members can set their own approval to "Always allow" to skip the confirmation on each call. "Blocked" hides the connector or tool, so Claude can't see it or call it. Both are set on the Connectors tab of the role editor.